Authentication comes before joining in a Zoom Meeting SDK integration on Linux, and initialization comes before both. The app first initializes the SDK and registers its event handlers, and then authenticates the SDK session or token. Only after that does it join or start the meeting or webinar, using credentials suited to the participant's role, and finally it handles in-meeting events along with network and media state updates. This four-stage lifecycle order is defined in the Meeting SDK Linux preflight runbook of the Zoom plugin in Anthropic's knowledge-work-plugins repository.